**I assumed I'd authenticate with an Anthropic key when listing memory versions on Bedrock. Where does it go in the curl command?**

The example curl request for List Memory Versions (Claude API, beta, on Amazon Bedrock) contains no Anthropic key. It authenticates with AWS Signature Version 4, or SigV4, using AWS credentials. Two curl options do the signing:

```bash
--aws-sigv4 "aws:amz:$AWS_REGION:bedrock" \
--user "$AWS_ACCESS_KEY_ID:$AWS_SECRET_ACCESS_KEY"
```

The `--aws-sigv4` value includes your AWS region and ends in `bedrock`. The `--user` value joins your access key ID and secret access key with a colon. The example uses the same `$AWS_REGION` variable in the host name, `bedrock.$AWS_REGION.amazonaws.com`, and it also adds the session token with `-H "x-amz-security-token: $AWS_SESSION_TOKEN"`.